An app built on the beta tool runner in Anthropic's SDK may find that a fallback model was passed over after a refusal. One explanation is the tool runner's default behavior: it runs on a thread. With server-side fallback (beta, Claude Messages API), where the API itself reruns a declined request on another model, skipping a fallback model is something the API might do on message threads.